On Monday, Noor added a Windows-specific program to a setup that had worked for months at her construction firm. By noon, site managers whose laptops were behind on updates reported that the line above their message box in Claude Desktop on 3P (third-party mode) had vanished, even on Macs.

She had added `platformOverrides` to `sessionStatusLine`. The `sessionStatusLine` key runs a program and shows the first line it prints, and `platformOverrides` sets a different program for Windows, macOS or Linux. An older version of the app rejects the whole setting if `platformOverrides` is present and shows no status line. It does not fall back to the setting's own `command`.

The fix is a matter of order. Noor removes `platformOverrides` for now, gets every device updated, and adds the attribute back only after all of them are current.